To test whether a retired Amazon S3 bucket still works, a developer of a genealogy research assistant plans to pick it for a workspace in the Claude Console and see if the save is rejected. The bucket's AWS roles, with fixed names such as `anthropic-efs-ingest`, were deleted earlier.

This test proves nothing. The bucket is customer-owned storage for Enterprise Frontier Safeguards (EFS, in beta) and shows as **Draining**: a workspace once used it, and none does now. When the IAM roles have fixed names, or on Claude Platform on AWS, Anthropic doesn't check a **Draining** bucket before the save. The save can go through while Anthropic is unable to write there.

The developer gets the roles back first and selects the bucket afterward. For a CloudFormation setup, redeploying doesn't restore access, so the Anthropic account team has to be contacted first.